**Task budgets plus compaction on a Claude message thread: OK?**

*Can I add the task budgets beta header to a thread that already compacts at a token threshold?*

No. Leave `task-budgets-2026-03-13` off any message thread that sends the `compact_20260112` edit, which is the beta edit that turns on threshold compaction in the Claude Messages API. When that header is present, the `compaction` block (the summary the API returns) might come back with a value in its `encrypted_content` field. If you then start a new thread with that block, the API answers the create request but does not store it, so you don't get a stored thread. When task budgets matter for your workload, drop the `thread` parameter and send the conversation as an ordinary request.